Kai, a cybersecurity company that builds on Claude, was founded on a bet that defending against AI-enabled attacks required collapsing and replacing the fragmented stack of security tools rather than adding AI on top of it. Co-founder and CTO Damiano Bolzoni explained: "When the foundation is fragmented, AI makes fragments faster. It does not close the gaps between them." He also said Kai was conceived and built at a moment when Claude and frontier models already existed.